**Versioning in the Claude Agent SDK for Python**

The Claude Agent SDK for Python tracks two separate version numbers. The SDK version is recorded in `pyproject.toml` and in `src/claude_agent_sdk/_version.py`. The bundled CLI version, which identifies the Claude Code CLI shipped inside the package, is recorded in `src/claude_agent_sdk/_cli_version.py`. Both numbers follow semver, the `MAJOR.MINOR.PATCH` scheme. Git tags in the repository use the format `vX.Y.Z`.